**`microsoft365.mcp.claude.com` and the write-action controls**

`microsoft365.mcp.claude.com` is the connector service to which the write-action controls of the remote Microsoft 365 connector apply. Those controls, for Claude Desktop on 3P, include approving write scopes, revoking them, granting them user by user in Microsoft Entra, and blocking write tools with `toolPolicy`. FedRAMP and GovCloud deployments use a different connector app ID and service hostname. Administrators of such a deployment contact their Anthropic representative about write actions.